**Q: Our company gateway exposes Claude under an internal alias, and Claude Desktop doesn't seem to know which model it is. Can I tell it?**

Yes, in a third-party (3P) deployment. Claude Desktop v4.29.0 (2026-10-27) added `behavesAs` to entries in `inferenceModels`. The key names the Claude model that sits behind a gateway alias, or behind any other Model ID that Claude Desktop can't identify. That ID then gets the named model's effort levels and limits.

Check one side effect before you roll it out. Once any `inferenceModels` entry sets `behavesAs`, sessions ignore `modelPicker` in people's own Claude Code settings. A single entry with the key is enough to trigger this.